On a bicycle repair shop's video support page, customers send photos of broken parts. The mechanic, Olu, would like a photo to appear inside the conversation so he can look at it while talking.

The chat client in the Zoom Video SDK for Web fetches a file from a chat message with `downloadFile`, given the message ID and the file URL. With two arguments it returns a cancel function. Passing `true` as a third argument gets the file as a blob instead. The Zoom plugin for Claude shows both forms:

```javascript
const cancelFn = await chatClient.downloadFile(messageId, fileUrl);

// Or get as blob for display
const blob = await chatClient.downloadFile(messageId, fileUrl, true);
const url = URL.createObjectURL(blob);
```

Olu's page needs the second form, because `URL.createObjectURL(blob)` turns the blob into a URL that can display an image or back a download link.